**Our log collector reads the log level from a field. Can the Claude apps gateway emit structured logs for it?**

Yes, since Claude Code 2.1.319. Set this for the Claude apps gateway:

```bash
CLAUDE_GATEWAY_LOG_FORMAT=json
```

The gateway's operational log lines then become JSON, and each carries three fields: `severity`, `time` and `message`. The option was added for log collectors like yours, which read the level from a field. Point your collector at `severity` for the level, `time` for the timestamp and `message` for the text of the log line.